`'allow'`, as the `result` of a Claude Managed Agents `user.tool_confirmation`, means permission and nothing more when the call targets a custom tool. The call was announced by an `agent.custom_tool_use` event with `evaluated_permission === 'ask'`, and allowing it does not cause it to be executed. Running the tool remains the client's job after the confirmation is sent. A handler for custom tools therefore needs code that performs the call in addition to code that confirms it.